A fitness coaching app has two buttons: one for coaches who open a session and one for clients who attend. Mei is writing the code behind them and wants to know what the two paths share and where they split.

The Zoom plugin in Anthropic's knowledge-work-plugins repository (`partner-built/zoom-plugin`) lays out both flows for the Zoom Meeting SDK React Native wrapper. The host start flow is:

```
initSDK(jwtToken)
startMeeting(zoomAccessToken=ZAK, meetingNumber)
```

The participant join flow is:

```
initSDK(jwtToken)
joinMeeting(meetingNumber, password)
```

Both begin with `initSDK(jwtToken)`, where `jwtToken` is the Meeting SDK JWT for SDK authorization. The ZAK token, used for host start, appears only in the host flow. Mei's coach button needs a JWT and a ZAK token, while the client button uses a JWT with the meeting number and password.